**Choosing a prompt style in Claude Code**

The right kind of prompt depends on how much you already know about the outcome you want.

**You know what is broken.** Be specific: name the file, describe the symptom and say what "fixed" looks like. This usually spares you a round of corrections. Rather than "fix the login bug", write:

```text
users report login fails after the session times out. look at token refresh in src/auth/, write a failing test that reproduces it, then fix it
```

**Two approaches are both reasonable and you prefer one.** State the preference at the start, since nothing in the code reveals it to Claude.

**You want the full feature rather than the minimum.** Claude in Claude Code tends to interpret a request conservatively and produce the smallest thing that meets it, because it can't see how much you hoped for. Adding `be ambitious` widens the scope, and you can list what the fuller version includes, such as error states or keyboard navigation.

**You are only exploring.** A loose question such as `what would you improve in this file?` is fine. The cost is a few more corrections along the way.

**You have a goal but haven't worked out the details.** Let Claude question you:

```text
I want to add rate limiting to the public API but haven't thought it through yet. Interview me until you could write the spec, then write it to SPEC.md.
```

Claude responds with multiple-choice questions on whatever is undecided and continues until your answers amount to a spec.